**Observing delegated work in Claude Managed Agents**

A multiagent session in Claude Managed Agents has a coordinator agent, which runs on the session's primary thread, and subagents, which take delegated tasks on threads of their own. A client that follows only the session-level stream gets an uneven view of this team. The primary thread's text is previewed while the model generates it, but whatever a subagent writes appears only once that subagent's entire turn has been buffered. When a research subagent works for two minutes, the observer has two minutes with nothing from it to watch.

Per-thread delta streaming removes that blind spot. Every session thread has a stream, and each of those streams takes the `event_deltas` parameter that the session-level stream already takes. Passing `event_deltas` on a subagent's thread stream makes its text preview live there, as it is written.

Two lifecycle features pair well with live viewing. The first is `initial_events`, a parameter of `sessions.create` that lets a session begin working in the very call that creates it. The second concerns `agents.update`, where the agent's current version is an optional concurrency key instead of a required argument. A caller can change an agent without the round trip of looking up its version first.

A fourth feature, `model.effort`, controls how hard Claude works on each inference call and is set separately for each agent. None of the four needs a special opt-in beyond the standard Managed Agents beta header, `managed-agents-2026-04-01`. In the Anthropic Python SDK, the header is supplied on each call as `betas=["managed-agents-2026-04-01"]`.